At the end of the month, Priya, who manages the office of a veterinary clinic, faces a pile of unsorted bank entries: supply orders, client card payments, a utility charge. She has to label each one, pair it with the right record, and check that the books agree with the bank.

The Intuit QuickBooks plugin for Claude, which brings QuickBooks Online bookkeeping into Claude, covers those three chores, according to its marketplace listing. The listing says users can "Categorize and match transactions, reconcile accounts." Categorizing is the labeling, matching is the pairing, and reconciling is the check that an account agrees with its statement. With the plugin, Priya could ask in a Claude conversation to categorize and match the clinic's transactions and then reconcile the account.